**Handover memo: our Claude Managed Agents setup on Claude Platform on AWS**

You are inheriting two agents, both on Claude Opus 5.5, and the monthly cost report. Here is how geography works for them.

*Platform.* Data residency for Managed Agents is listed as available in two places, the first-party Claude API and Claude Platform on AWS. Someone will ask about Claude Models on Google Cloud (Anthropic managed). Its data residency support lists the Messages API only, so it is not an equivalent home for these agents.

*Where the model runs.* This is the inference geo. The release-notes agent has `inference_geo` pinned to `"us"` in its model configuration. The test-triage agent has no pin at all, which means it follows the workspace's default inference geo on each request. An empty field on that agent is a dependency on the workspace default, so check that default when you need to know which geography serves its model requests.

*Where data is stored at rest.* This is the workspace geo, a setting independent of inference geo. Don't look for a way to change it: Claude Platform on AWS does not make it configurable for Managed Agents or for the Messages API. Our sessions run with workspace geo `"us"` whichever inference geo they use.

*Cost.* On Claude 4.6 and later models, US-only inference is priced at 1.1x the standard rate, and that multiplier applies to model requests in sessions whose agent pins `"us"`. Global routing keeps standard pricing. The Usage and Cost Analytics API is the Claude Platform API for tracking usage and costs by inference geo.